The "Dead ends" rule in the math-proof plugin's siege skill, in force from round ESC_ROUND on, defines when the judge may call a route dead. That takes a precise statement that was REFUTED together with the result file that refuted it, recorded in exactly that form. One result file reporting an obstruction, a failed search inside one ansatz or one candidate, or that a route reaches only part of the goal, closes that candidate and not the route. Such routes go under the open gaps as 'set aside, not refuted', open to re-attack.